Customers of a grant-writing assistant sometimes get two identical "your draft is ready" texts. The app runs on Claude Managed Agents and sends a text whenever Anthropic notifies its server that a session has gone idle.

Managed Agents webhook deliveries can be retried, so the same event may arrive more than once. The payload's top-level `id` is per event rather than per delivery, and every retry carries it unchanged. It is the same value as the `webhook-id` header, and it is the key to dedupe on.

After `client.beta.webhooks.unwrap()` in the Python SDK returns the verified `event`, a Flask handler checks the ID before doing any work:

```python
if event.id in seen_event_ids:
    return "", 204
seen_event_ids.add(event.id)
```

`seen_event_ids` is the app's own record of IDs it has seen. A repeat is still acknowledged, here with 204, but the text is not sent again.